"I changed the model for this run, so why did the budget-table specialist stay the same?" asks a developer of a grant-writing tool, in which one agent directs the work and delegates pieces of it.

In a multiagent session of Claude Managed Agents, the directing agent is the coordinator and the agents it can draw on form its roster. Overrides passed through the `agent_with_overrides` form at session creation reach the coordinator and its `{type: "self"}` copies. They go no further. A roster agent referenced by ID always uses its own as-created configuration.

For the grant tool, an override of `model`, `system`, `tools`, `mcp_servers` or `skills` changes the coordinator and its copies for that one session. The budget-table specialist is listed by ID, so it keeps the settings it was created with regardless of what the session overrides.